Pasting encoded file contents into a cluster editor by hand is how an engineer at a solar panel installer last updated the certificate for Claude's link to the site survey service. He would like one repeatable command.

On a Helm install of an MCP tunnel in Claude Enterprise with your own certificates, renewal means updating the `tunnel-tls` Secret that `serverCertSecret` names. After the new certificate passes its check, he runs this from the directory that holds the new `tls.crt` and `tls.key`:

```bash
kubectl -n mcp-tunnel create secret generic tunnel-tls \
  --from-file=tls.crt --from-file=tls.key --dry-run=client -o yaml |
  kubectl -n mcp-tunnel patch secret tunnel-tls --patch-file /dev/stdin
```

An install with another install name uses that name in place of `mcp-tunnel`. Both files go to each install, and the proxy loads the new certificate with no restart.